# Incident review (example): the install nobody fingerprinted

This fictional review concerns an MCP tunnel in Claude Enterprise with two Docker Compose installs, A and B. Both ran release 3.0.0 or later, neither used its own server certificate, and B had added hosts.

**What happened.** An engineer saw two certificate authorities (CAs) under **Certificates** on the tunnel's page. She printed the fingerprint on install A, matched it to one CA, and asked the Primary Owner to revoke the other. Install B was still using that other CA, and its requests failed as soon as the revocation took effect.

**Recovery.** After a revocation, the failures last until an Owner adds the CA again or the team replaces the CA. The Primary Owner added it again.

**Cause.** A fingerprint identifies the CA of the install where it was printed. The value from A was correct, but it revealed nothing about B.

**The missed step.** A Docker Compose install of this kind stores its CA certificate at `data/ca.crt` inside the deployment directory. Because B had added hosts, the command needed to run in that directory on B's first host:

```bash
sudo cat data/ca.crt | openssl x509 -noout -fingerprint -sha256 | cut -d= -f2 | tr -d : | tr A-F a-f
```

**Follow-up actions.**

- Print the CA fingerprint for every install and match each one under **Certificates** ahead of any revocation.
- Send the revocation request to an Owner, which means an Owner or Primary Owner, only once those fingerprints are collected.
- Record which machine is the first host of install B.